A support technician at an insurance firm gets two tickets about lapsed company logins. One developer says her coding assistant refused once and then launched on the second try. The other says his refuses every time. The technician wonders why the behavior differs.

The Claude Code version explains it. The firm manages Claude Code from the Enterprise Admin Console. After an organization sign-in ends, versions before 2.1.336 refuse at most one start and can then start without the organization's connection, the provider or gateway on the console's **Connection** page. The first developer's successful launch doesn't show that she's using that connection.

The wording gives another clue. In Claude Code 2.1.336, the message begins `Claude Code did not start because your sign-in to your organization has ended`. Both developers renew by running `claude auth login` and selecting the organization.